**Canopy build plan: badges and avatars**

The build plan for Canopy, a JIRA-like project management app described in `prompts/canopy/BUILD_PLAN.md` of Anthropic's archived `riv2025-long-horizon-coding-agent-demo` repository, specifies badges as pills 20px high with 11px text. Label badges take their background from the label's own color at 15% opacity. Avatars are circles in three sizes: 24px (small), 32px (medium) and 40px (large). Each has a 2px solid white border, intended for groups in which avatars overlap, and shows initials in uppercase.